**Tidying a change before sharing it**

A game developer who mostly works alone has edited several files in someone else's C# library. His editor uses his own spacing and style habits, and he wants his changes to match the project before anyone reviews them.

The library is the Anthropic SDK for C#, kept in the GitHub repository anthropics/anthropic-sdk-csharp, and its CONTRIBUTING.md lists two scripts under "Formatting and linting":

```sh
$ ./scripts/format
$ ./scripts/lint
```

Formatting means laying code out in a consistent style, and `./scripts/format` handles it. Linting means checking code automatically for problems, and `./scripts/lint` handles that. The developer runs both scripts in his clone of the repository, which lets him rely on the project's own tooling.